**Works on Bedrock, fails on Google Cloud**

The same desktop automation request can succeed on Amazon Bedrock and return a 400 on Google Cloud or the Claude API. This happens when the request declares the earlier computer use tool, `computer_20251124`, and the model is Claude Opus 5.5. Bedrock continues to accept that tool for Opus 5.5, while the other two platforms accept nothing but the computer toolset:

```json
{"tools": [{"type": "computer_toolset_20260801"}]}
```